# Questions and answers: controlling thinking on Claude Haiku 5.5

*Can a Messages API request still give the model a thinking budget?*

Not on Claude Haiku 5.5. The value `{"type": "enabled", "budget_tokens": N}`, which Claude Haiku 4.5 accepts, triggers a 400 error. Its successor is adaptive thinking combined with effort, a setting that governs how much the model thinks:

```json
{
  "model": "claude-haiku-5-5",
  "max_tokens": 16000,
  "thinking": { "type": "adaptive" },
  "output_config": { "effort": "medium" },
  "messages": [{ "role": "user", "content": "..." }]
}
```

*What happens when the `thinking` field is left out?*

Claude Haiku 5.5 uses adaptive thinking anyway. Omitting the field and sending `{"type": "adaptive"}` are both valid ways to run with it.

*How is thinking switched off?*

Send `thinking: {"type": "disabled"}`. Adaptive thinking stays on for Claude Haiku 5.5 unless a request does this.

*Our Claude Haiku 4.5 workload ran with no thinking to save tokens. What is the recommended equivalent?*

Choose a lower level for `output_config.effort`. The same advice covers workloads that used a small budget. With lower effort Claude Haiku 5.5 reasons less, and on simpler requests it can go without thinking entirely.

*Does thinking have a token allowance apart from the answer?*

No. On Claude Haiku 5.5, thinking counts toward `max_tokens`. With a tight limit, the response can finish with `stop_reason: "max_tokens"` while no text has been written yet.

*Which fix suits that early stop?*

Two are available. Raising `max_tokens` leaves room for both the reasoning and the reply. Lowering the effort level reduces how much Claude Haiku 5.5 thinks.